A cleaning-service owner learns that one of her contractors clocked in Tuesday and never clocked out. She asked him, knows the real times and wants them entered in Gusto.

The payroll-prep skill in Anthropic's small-business plugin allows exactly one way to change a punch: Gusto's `record_time` tool. Claude writes only the times the owner stated, shows them to her first, and sends them as an `update` of the existing shift rather than a second entry. An assumed time is never written. Before the call, the skill has Claude read the `record_time` row of `../../shared/connector-call-shapes.md`, which covers the parameters that refuse if missing: timezone, job on Gusto's own tracking, and which id counts as the shift.

One trap applies to her case. A contractor's confirmed hours come back with blank clock times on re-read, and they should not be written again.